Right after tightening an outbound firewall rule, network engineer Sanjay probes the proxy for his Claude Code runners, gets a healthy answer, and is ready to close the ticket.

His probe is the readiness check of the self-hosted Agent Proxy, run on the proxy's machine as the proxy's account:

```bash
curl http://127.0.0.1:8081/readyz
```

It answers 200 once Anthropic has accepted a heartbeat from the proxy. The answer can lag behind a problem, though: `/readyz` can keep answering 200 for up to 90 seconds after heartbeats start to fail. A 200 a few seconds after the firewall change therefore doesn't show that heartbeats still succeed.

Sanjay waits more than 90 seconds and runs the check again. A 503 that lasts would send him to the list of Agent Proxy errors.